**Q: I put one of our RBAC groups in `rbac_group_ids` on a Claude Enterprise invite and got `rbac_group_grants_owner_access`. Could I leave the group out and add the person to it through the API later?**

That route is closed too. The Create Invite endpoint (`POST /v1/organizations/invites`) returns HTTP 400 with `rbac_group_grants_owner_access` when a role attached to an RBAC (role-based access control) group in the request grants owner access. The Claude API does not add members to such a group, whether directly or through an invite. It also does not remove that group's members or delete the group.

Make the change in the organization's admin settings in Claude. The restriction comes from the owner access that the group's role grants.